An auditor pastes a transaction's hash into Claude Code and asks for a TRES Finance ledger link to it, "limited to March". She assumes both conditions will apply together.

They will not. When `transactionHash` is set in a TRES Finance ledger URL, the dashboard ignores any date filter. The `transactionHash` parameter takes one hash or several joined by commas, and once it is present, a range given through `fromDate` and `toDate` has no effect on the view.

For that reason the tres-ledger-link skill, part of the TRES Finance plugin for Claude Code, makes this a point in its Step 4 validation checklist. It tells Claude to warn the user when their request contains a date as well as a hash. The auditor learns from that warning that the March limit is not being applied.